**Q: Our Standard and Premium seats have flipped to Claude Enterprise seats. What should I double-check as an admin?**

Four checks are recommended after the Claude Enterprise seat migration:

1. **Seat counts:** open Organization settings → Billing and confirm that the number of Claude Enterprise seats matches what you expect.
2. **User assignments:** in Organization settings → Members, spot-check that users have the Claude Enterprise seat.
3. **Budget caps:** under Organization settings → Usage, verify that org-level and individual spend caps carried over.
4. **SCIM mappings:** if you use SCIM provisioning with group mappings enabled, confirm that group assignments reference the new seat type.